Ingrid handles software procurement for a logistics company. The finance team has asked for an AI platform to help with closing the books, and she remembers that the company already has a commitment with Anthropic. She wonders whether that commitment can go toward the new purchase.

If the platform is BlackLine Systems, it can. BlackLine Systems, an agentic finance and accounting platform powered by Claude, is available through the Claude Marketplace. An organization with an existing Anthropic commitment can apply that commitment to it there.

The condition is that the commitment already exists, which is true in Ingrid's case. For the next step, the BlackLine Systems page on the Claude Marketplace says: "Contact our team to find the right path for your organization." Ingrid can make that contact, mention the existing Anthropic commitment and ask how to apply it to BlackLine Systems.